A radio-drama script service adjusts one setting on its backup model's entry. The field name is allowed, yet the whole request is rejected with a 400 `invalid_request_error` of this form:

```text
the effective fallback request for '{entry}' is invalid with `fallbacks[].{field}` overridden: {reason}
```

Server-side fallback, a beta on the Claude API and on Claude Models on Google Cloud (Anthropic managed) under the header `server-side-fallback-2026-07-01`, lets each `fallbacks` entry override settings for its model. The API checks the combination: the original request with the entry's settings applied must be valid for the model that the entry names.

Each placeholder helps the developer. `{entry}` identifies the fallback model, `{field}` is the overridden setting, and `{reason}` explains the problem. Changing that field on the entry as `{reason}` directs resolves the error.